Stopping rules are the exit conditions built into an eval-driven cost-reduction search, the procedure for making a Claude-powered app cheaper at equal-or-better quality. There are four. Prompt editing ends after two consecutive variants fail to beat the incumbent (the current best configuration) beyond the noise band. Effort cuts end inside the noise band. The model×effort walk ends when no unprobed cell projects under the incumbent's cost and its extension trigger is quiet. The whole search ends at the joint confirm, which leads either to shipping or to an honest report.